Notion and Guru are both included servers in the Enterprise Search plugin of the anthropics/knowledge-work-plugins repository, while Confluence and Slite are named as other options alongside them. These four products share one connector category, the knowledge base, and the plugin's files refer to whichever of them is connected by the placeholder `~~knowledge base`.